Priya maintains business applications for a logistics firm and does most of her coding in Claude Code. Her team's user interfaces are built on SAP Fiori, and she wants to know whether a ready-made add-on exists that brings tools for that kind of work into her coding assistant.

The SAP Fiori MCP Server fits that need. It is a plugin listed in the Claude plugin marketplace at claude.com/marketplace/plugins/sap-fiori-mcp-server. The listing describes it as an "MCP server for SAP Fiori development tools for Claude Code." That description matches both halves of Priya's question: the tools it provides are for SAP Fiori development, and the product it serves is Claude Code.

To look into it, Priya opens that marketplace page. The page carries the plugin's description, an install entry, and a "View source" link under "Plugin source" for reading the plugin's code.